**Q: Most RTMS material I see covers meetings. Our team works with Zoom Contact Center and Zoom Phone, so what do the events and app types look like for those?**

Both appear among the products supporting RTMS in the webhooks reference of the partner-built Zoom plugin (anthropics/knowledge-work-plugins). Zoom Contact Center uses `contactcenter.rtms_*` events and a Contact Center App. Zoom Phone uses `phone.rtms_*` events and a General App, the same app type that meetings and webinars use.

For these two products, the reference gives the same wildcard pattern for both the start and stop events, and it does not name the payload ID, the field that identifies the stream's subject (`meeting_uuid` for meetings). It says "See Zoom docs" for that. Zoom's RTMS event reference is at https://developers.zoom.us/docs/rtms/event-reference/.